An IT administrator at a property investment company keeps an inventory of every tool that staff install. The deals team wants to add a real estate document reviewer to Claude, and he needs two entries for his records: what parts it contains and what address it connects to.

The tool is CREparser Deal Review, a plugin in the Claude marketplace, and it includes two components. The first is Creparser Deals, which connects to `mcp.creparser.com`. The second is `deal-review`, which reviews commercial real estate deal documents using the `cre_*` tools, meaning tools whose names begin with `cre_`. His inventory entry therefore names Creparser Deals and `deal-review` as the parts, and records `mcp.creparser.com` as the address that Creparser Deals connects to. Both components are listed under "What's included" on the plugin's marketplace page.